**Q: I'm new to Zoom Apps. A call in my app works on my laptop but fails for a colleague who runs a different Zoom client version. How can the app tell what it's allowed to call?**

Ask the client at runtime. Not all APIs of the Zoom Apps SDK (`@zoom/appssdk`) are available in all Zoom client versions, so the migration guide in the Zoom plugin's zoom-apps-sdk skill says to always check. Call `zoomSdk.getSupportedJsApis()`, read the `supportedApis` list from the result, and test for the API's name with `includes` before using it:

```javascript
const { supportedApis } = await zoomSdk.getSupportedJsApis();

if (supportedApis.includes('authorize')) {
  await zoomSdk.authorize({...});
}
```

Here `'authorize'` is the API being checked; substitute the name of whichever API your app is about to call.